**Q: How do Zoom's permissions work for seeing and changing who is on a whiteboard project?**

Four classic OAuth scopes with the prefix `whiteboard_project_collaborator` handle it, according to the reference in the partner-built Zoom plugin for Claude (anthropics/knowledge-work-plugins repository).

For viewing, `whiteboard_project_collaborator:read` and `whiteboard_project_collaborator:read:admin` both cover Get collaborators of a project.

For changes, `whiteboard_project_collaborator:write` and `whiteboard_project_collaborator:write:admin` both cover three APIs: Share a project to new users, Update project collaborators, and Remove the collaborator from a project.

In each pair, the scope without `:admin` is described in terms of the user's project collaborator information, and the `:admin` scope in terms of the account's.